The manual review checklist and version pinning are the safeguards for custom Agent Skills deployed through the Claude API. The checklist is a set of eight vetting steps completed before deployment, starting with reading everything in the Skill's directory and ending with a search for data exfiltration patterns. Both safeguards matter because Claude Enterprise's automated Skill content scanning doesn't cover the API. A Skill sent to `/v1/skills`, the Skills API, is not scanned for signs of malicious behavior, and uploading it from the Claude Console does not change that.